"How teams at Anthropic use Claude Cowork," a guide from Anthropic, describes a compounding effect when plugins are layered in Claude Cowork. Each plugin is useful on its own, the guide says, but together they are more than the sum, because context from one plugin informs the others. Its example comes from product management and involves three plugins: a customer complaint from the sales plugin shapes the priority call in the product plugin, and that call is grounded in usage data from the data plugin.